**Q: Any simple wording to cut down on made-up answers?**

Tell the model that it may say it isn't sure. Anthropic's "Best practices for prompt engineering for 2026" says that giving the AI explicit permission to express uncertainty rather than guess reduces hallucinations and increases reliability. Its example is a request about financial data: "Analyze this financial data and identify trends. If the data is insufficient to draw conclusions, say so rather than speculating." The second sentence grants the permission. According to the article, this simple addition makes responses more trustworthy because it allows the model to acknowledge limitations.